**Worked example: ten Evidence questions for a California student**

A student preparing for the California bar uses the bar-prep-questions skill from the law-student plugin in Anthropic's claude-for-legal repository and asks, "run me 10 Evidence questions". The skill's instructions play out as follows.

First comes confirmation of the subject (Evidence), the count (10) and the format, which may be MBE (Multistate Bar Examination multiple choice), essay or mixed. California has a state-specific component, and Evidence is one of the subjects where rules diverge, along with PR (professional responsibility), Civ Pro and Criminal. Claude therefore also asks whether to use the UBE/majority rule, the state-specific rule, or a mix. Suppose the student picks MBE format and mixed rules.

Claude checks `session_history`, the record of past sessions, and weights the ten questions toward subtopics the student has missed. A classic MBE question, the format of the traditional UBE, has a fact pattern, a call of the question and four answer choices, only one of them correct. The questions arrive singly, and each answer is followed by the correct choice, the reason each other choice fails, and any jurisdiction split.

Suppose that on one question California is known to diverge, but Claude is not confident of the specific current rule. The skill forbids inventing it, since a wrong California rule stated confidently costs more than flagged uncertainty. Claude adds a flag that begins `[UNCERTAIN: CA's exact rule here — verify against CA-specific prep materials`.

If the student gets six right, the entry appended under `session_history` in `study-plan.yaml` records `date`, `subject: Evidence`, `type: bar-prep-mbe`, `n_questions: 10`, `score: 6`, `weak_subtopics` and `jurisdiction_mode: mixed` (the other values are `ube` and `state-specific`). Had the student no `study-plan.yaml`, the entry would go to `~/.claude/plugins/config/claude-for-legal/law-student/session-history.yaml`.